After a file went missing, an operations engineer named Siobhan wants to establish whether the assistant in a remote Claude session really ran a delete command. She finds an approval in the transcript and is ready to close the question.

The transcript cannot settle it alone. In the Compliance API's remote session transcript, entries with `role` `control` hold permission requests and the answers to them. An `allow` there does not prove that the call ran, and neither does the presence of a tool result.

Absence proves little as well. Calls and approvals can be incomplete, and an `assistant` entry with `content_unavailable` true can stand for tool calls that were withheld. Siobhan should treat the `control` entries as a record of what was requested and decided, and confirm the deletion from other evidence.